Under deadline, a tester on a warehouse rewrite sees that one P0 business rule is still reported as untested. Its only test is marked as skipped, and a colleague suggests pasting the rule's number into a test name or deleting the marker.

The Code Modernization plugin for Claude Code rejects that shortcut in its `modernize-verify` command. A rule with an id such as `RULE-017` counts as tested only when a test that ran and passed backs it; a rule that only a skipped, pending or failing test names is "named, not run". For P0 rules that are "named, not run" or named by no test, the test that pins each rule must run and pass. Someone writes or enables it and keeps its result file, and `modernize-verify` is then run again. Adding an id or dropping a skip marker without that passing run proves nothing.